**Q: After a refactor, my Claude API coding agent runs the whole test suite and all the log output lands in the main conversation. All I need back is pass or fail. Is there a pattern for that?**

A: Give that step to a subagent, a nested agent loop that handles one self-contained, bulky job. The logs pile up inside the subagent's own loop, and the parent receives a single line in return. You can optionally run the subagent on a cheaper model than the parent. Check one thing first: does the model making the next decision need the intermediate material to judge well? If it must read the failures themselves to choose a fix, a one-line answer starves it, and the step belongs in the main loop.